**Annotated listing: the jobs hidden in a Python Messages API agent loop**

The listing below is a simplified hand-written agent. `task`, `tools` and `execute_tool` come from the surrounding application. The comments mark jobs that Claude Managed Agents (beta) lifts out of your code.

```python
messages = [{"role": "user", "content": task}]  # A
while True:
    response = client.messages.create(
        model="claude-opus-5-6",
        max_tokens=1024,
        messages=messages,  # A
        tools=tools,
    )
    messages.append({"role": "assistant", "content": response.content})  # A
    if response.stop_reason == "end_turn":  # D
        break
    for block in response.content:
        if block.type == "tool_use":
            result = execute_tool(block.name, block.input)  # B, C
            messages.append(
                {
                    "role": "user",
                    "content": [
                        {
                            "type": "tool_result",
                            "tool_use_id": block.id,
                            "content": result,
                        }
                    ],
                }
            )
```

**A. History.** The program builds the messages array, adds each assistant response and passes everything back on the next call. After migration the session stores that history.

**B. Tool execution.** Each `tool_use` block is run by the application, and its output returns in a user message whose `tool_use_id` is the block's ID. Built-in tools in Managed Agents run automatically, which leaves only custom tools for the client.

**C. The sandbox.** No line names it, yet whenever `execute_tool` runs agent-generated code, the application must have provisioned somewhere to run it. A Managed Agents session brings its own sandbox for code execution, file operations and bash, and the built-in tools operate inside it.

**D. Termination.** The `end_turn` check makes the application responsible for ending the loop. A session reports completion itself by emitting `session.status_idle`.